**How to reach parameters and endpoints that the Anthropic Ruby SDK does not document**

The Anthropic Ruby SDK offers two routes for Claude API calls that fall outside its documented methods and parameters. One adds data to an existing method, and the other calls an arbitrary path.

**Add a parameter to any endpoint.** Put it under `request_options:`. Query string values go in `extra_query`, body fields in `extra_body`, and headers in `extra_headers`.

```ruby
anthropic = Anthropic::Client.new
value = "example"
message = anthropic.messages.create(
  max_tokens: 1024,
  messages: [{role: "user", content: "Hello, Claude"}],
  model: :"claude-opus-5-6",
  request_options: {
    extra_query: {my_query_parameter: value},
    extra_body: {my_body_parameter: value},
    extra_headers: {"my-header": value}
  }
)
```

**Read an undocumented response property.** Bracket access works for unknown fields as well as known ones:

```ruby
puts(message[:my_undocumented_property])
```

**Call an undocumented endpoint.** The client's `request` method accepts the HTTP method, path, query, headers and body, and the call still gets the SDK's authentication, retries and similar handling.

```ruby
response = anthropic.request(
  method: :post,
  path: '/undocumented/endpoint',
  query: {"dog": "woof"},
  headers: {"useful-header": "interesting-value"},
  body: {"hello": "world"}
)
```

**Control what goes in.** When an `extra_` entry has the same name as a documented parameter, the extra value wins. That makes the three options a security concern, and they should receive trusted input data only. Before adding a key, check whether it collides with a parameter that the call already passes, such as `model` or `max_tokens`.